An agent that was developed on Claude Opus 4.8 and is headed for `claude-opus-5-6` has one beta feature worth experimenting with after the switch. Agents from Claude Opus 4.1, 4.5, 4.6 and 4.7 get the same pointer. It is aimed specifically at agentic work, and the Claude Opus 5.6 migration checklist for the Messages API phrases it as something to try. The feature is called task budgets.